Someone who gets an app from Claude on Claude.ai and asks no questions about it may still be checking it by running the code, testing the app elsewhere or showing a draft to a colleague. Another user may skip questions because the work looks done, or because the task, like designing a UI rather than writing a legal analysis, rewards looks or function more than factual precision. Anthropic listed these three as possible explanations, without settling on one, for lower evaluation of artifacts (code, documents, interactive tools) in its February 2026 AI Fluency Index report.